To find out which published pages your Claude Code session is monitoring for comments, look at the session's task list. These pages are artifacts, hosted on claude.ai, and comment watching for them exists in v2.1.228 and later. The watches that Claude Code began without being asked are collected under a single **System tasks** row, and pressing `Enter` there reveals them. The command that opens the list is:

```text
/tasks
```